Dmitri, an open-source developer, has a concrete protocol change in mind and three collaborators ready to write it up. He assumes he must first find a discussion group willing to back the effort, and he has been postponing the work until he does.

Under SEP-1302 (created 2025-08-05, Final), no such backing was needed. The proposal, which formalized Model Context Protocol Working Groups (producing deliverables) and Interest Groups (discussing problems), considered requiring every Working Group to be owned or spawned by a "sponsor" Interest Group, to show the community a clearer progression of ideas. It rejected that rule to avoid another layer of governance and to stay aligned with how the less formal groups already worked. Interest Group input was welcome but not required, so Dmitri's use cases could come from anywhere when he fills in the Working Group template. The SEP is a historical record of the accepted design.